Suppose a Java chat window has a Stop button that quits reading Claude's streamed reply after a few lines. Once that happens, the program should not expect an assembled message, because the Anthropic Java SDK delivers one only for a stream that was read all the way through. Asking for it anyway produces an exception. The call that behaves this way is `accumulator.message()` on a `MessageAccumulator`, the helper that collects stream events into the final `Message`.